A plugin command in Claude Code can succeed and still have what it wrote to a settings file ignored. This happens when the file has an error: Claude Code disregards all of it, the command's change included, until someone fixes it. After `claude plugin install`, `enable`, `disable`, or `claude plugin marketplace add` prints its success line in the shell, a warning names the file:

```text
⚠ /home/user/.claude/settings.json does not load (its "permissions" is not valid), so Claude Code ignores the whole file, including anything this command wrote there. Fix the file, then run this command again if its change is missing. If a newer Claude Code wrote the file, update Claude Code instead.
```